Placing an acquisition target's valuation in context requires a peer set. A user who names comparable companies gets those companies used. When no comps are given, Claude is told to find 3-5 public peers with the competitors tool and collect four metrics for each one: enterprise value to revenue and enterprise value to EBITDA, both on a next-twelve-months (NTM) basis, plus revenue growth % and EBITDA margin %. This procedure comes from the Corporate Development reference of the tear-sheet skill in the S&P Global plugin.